**Do users need the AWS CLI to sign in to Bedrock with AWS SSO?**

*I've always assumed SSO to AWS means installing the CLI everywhere. Does Claude Desktop on 3P need that for Amazon Bedrock?*

It doesn't. Setting `inferenceBedrockSsoStartUrl` turns on in-app AWS sign-in, which works without the AWS CLI. The key is a string, available since Claude Desktop 1.6259.0. Set it together with the SSO region, account ID and role name:

```xml
<key>inferenceBedrockSsoStartUrl</key>
<string>https://d-xxxxxxxxxx.awsapps.com/start</string>
<key>inferenceBedrockSsoRegion</key>
<string>us-east-1</string>
<key>inferenceBedrockSsoAccountId</key>
<string>123456789012</string>
<key>inferenceBedrockSsoRoleName</key>
<string>BedrockInference</string>
```

The values above are examples. These keys are consent-required: delivered by a bootstrap server, they wait for user approval unless machine-scoped device management set that server's address. The AWS CLI v2 requirement belongs to the named-profile approach.